To settle what an AI agent may do alone, Twilio Director of Product Michael Carpenter sorted operations into four levels. Deleting resources, force-pushing and skipping hooks are never done autonomously (tier four). Purchasing numbers, configuring webhooks and deploying code wait for a human's approval (tier three). Sending a rate-limited test SMS is permitted under guardrails (tier two), and read-only queries such as status checks and logs run with full autonomy (tier one). This is the four-tier risk model of the Feature Factory, Carpenter's Claude Code project.